**Questions from an organization admin about the Claude Academy connector**

*What is it?*
It is a read-only connector that lets Claude search and read Claude Academy, Anthropic's learning site for Claude.

*Do I have to do anything before members can use it?*
Possibly. On Team and Enterprise plans, an organization owner or admin may need to enable the connector for the organization first.

*What do members do after that?*
In Claude on the web or desktop, they open Customize → Connectors, choose Discover, locate Claude Academy, and click Connect. Then they check in a chat's tools menu that Claude Academy is enabled.

*A member can't see it under Discover. Is there another route?*
Yes. If it isn't in the directory yet, it can be added as a custom connector named "Claude Academy" pointing to https://academy.claude.com/mcp.

*Does Claude Cowork need its own connection?*
No. Cowork shares its connectors with Claude on the web and desktop, so connecting once under Customize → Connectors covers Cowork sessions too.

*Are there credentials to issue?*
None. The connector is anonymous, with no account, sign-in, or token.

*What does the server see?*
It receives only the search words or page path Claude sends in a tool call, and it does not see the conversation. Logs capture the tool called, the filter values, the page read, the result count or an error code, and the name and version that the Model Context Protocol (MCP) client reports. They never contain the search text or who the user is. One of Anthropic's service providers also processes the search words where search ranks by meaning.